**Q: Is there a way to read response headers and still get the normal parsed message from one Claude API call? I'm using the TypeScript SDK.**

Call `.withResponse()` on the `APIPromise`, the promise that most Anthropic TypeScript SDK methods return. You get the parsed result as `data` and the raw `fetch()` `Response` as `response`:

```typescript
const { data: message, response: raw } = await client.messages
  .create({
    max_tokens: 1024,
    messages: [{ role: "user", content: "Hello, Claude" }],
    model: "claude-opus-5-6"
  })
  .withResponse();
console.log(raw.headers.get("X-My-Header"));
console.log(message.content);
```

Normally `.withResponse()` reads and parses the body before it returns. There are two exceptions: requests with `stream: true` and file downloads. In those cases `data` is the unread stream or `Response`, and reading it is left to you.